**What would I even type to Claude once the Adaption plugin is added?**

Plain requests work, and the Adaption plugin's listing in the Claude marketplace offers examples. To see what is in your Adaption account, it suggests "List my Adaption datasets". To bring in data and prepare it, there is "Import this Hugging Face dataset and adapt it for fine-tuning". To move on to training, the listing gives "Start fine-tuning on my adapted dataset and pick a suitable base model". These three prompts span viewing datasets, preparing one, and launching a fine-tuning run from the conversation.